A team moving up from Claude Opus 4.7 on May 28, 2026 found several things unchanged in the new Opus release. Screenshots and other images could still measure up to 2,576 pixels on the long edge. A request with a non-default `top_k`, `top_p`, or `temperature` value still failed with a 400 error. The tools and platform features available were the same set too. The model sharing all of this with Claude Opus 4.7 was Claude Opus 4.8 (`claude-opus-4-8`).